When should a Claude cost search stop trying higher effort levels on a model? One stopping signal is in the telemetry: effort went up a step, yet the thinking tokens actually realized did not change. Anything further along that row of the model × effort grid would cost more while delivering the same cell, so the row counts as exhausted. The condition is known as a dead effort dial, and it is judged for each model family separately.